**How to fill in the Data Note of the drift analysis**

The portfolio-rebalance-review skill in Anthropic's Claude for Financial Advisors plugin uses `templates/drift-analysis.md`, whose Data Note records where the numbers came from. Work through it as follows.

1. List each system read and the as-of date that system states.
2. Give the household total and how it reconciles: every account and asset-class subtotal ties to it, or these do not, by this much.
3. State whether the view is with or without fund lookthrough and what that changes, or write "not applicable".
4. If the analytics pass ran, give the name and date of the saved portfolio it read.
5. Report QTD, YTD, 1yr and 3yr performance net of fees against the assigned benchmark, as the system or a report the advisor uploaded or pasted states it. A benchmark return not tied to this household becomes "— pending assigned benchmark". When nothing connected or supplied gives performance, write "— pending [system]".
6. Name any position proxied or left out at the advisor's direction, with its value.
7. Add "Fee basis" only if a read carrying the analytics platform's own advisory-fee assumption is included. State the assumption and how it differs from net-of-fees performance.
8. Choose one reference label: a dated IPS (investment policy statement); an assigned model; target bands the advisor supplied, with no IPS on file; an advisor-selected illustrative model, which is not a client IPS; a quoted stated tolerance captured by the meeting-intelligence tool or CRM; a stated numeric tolerance; or "no stated reference on file". Every figure below repeats that form exactly. The quoted tolerance from the meeting-intelligence tool or CRM is context only, and no within/outside is computed from it.
9. Note any earlier figure this pass superseded and why, or omit the line.